**Support reply: "I switched to `auto` and my agent still stops to ask"**

*Question.* We run Claude Managed Agents (beta header `managed-agents-2026-04-01`) with curl. We changed our tools' permission policy from `always_ask` to `auto` to get rid of approval pauses, yet some calls still wait. Is this a bug?

*Reply.* That behavior is expected. A permission policy governs whether a tool call has to wait for your approval, and `auto` is no promise that a call goes straight through. When `auto` makes no determination about a call, the event describing it is marked `"evaluated_permission": "ask"`, exactly as it would be under `always_ask`, and the call stays on hold until your client responds.

Keep your approval code, and make sure it looks at every kind of tool-use event. The mark can appear on `agent.tool_use`, on `agent.mcp_tool_use` and on `agent.custom_tool_use`. Copy the `id` of the marked event into `tool_use_id` and send a confirmation:

```bash
curl -X POST https://api.anthropic.com/v1/sessions/$SESSION_ID/events \
  -H "Content-Type: application/json" \
  -H "x-api-key: $ANTHROPIC_API_KEY" \
  -H "anthropic-version: 2026-10-21" \
  -H "anthropic-beta: managed-agents-2026-04-01" \
  -d '{"events": [{"type": "user.tool_confirmation", "tool_use_id": "sevt_abc123", "result": "deny"}]}'
```

The field is named `tool_use_id` for all three event types, custom tools included. The similar `custom_tool_use_id` is a field of a different event, `user.custom_tool_result`.

Since your goal was fewer interruptions, you may be tempted to send `allow` to everything that pauses. Please don't. `result` takes `allow` or `deny`, and the answer should come from a person you ask or from a rule you have written. If nobody is watching the run, send `deny`.